A market analysis app shows a spinner until the background job "reports back" to the main agent. The job finishes, the agent even writes its summary, and the spinner keeps turning because the code is waiting for a message from the job.

In Claude Managed Agents dynamic workflows (beta, header `managed-agents-2026-04-01`), a workflow run's end reaches the agent off the stream. After `workflow_run.status_ended`, the server sends the agent an *ending notice*, and the agent takes a turn on it. The notice is not an event on any stream, so waiting for an `agent.thread_message_received` from the run is the bug.

The app should use `workflow_run.status_ended` to learn that the run is over. The events of the agent's following turn are visible. The work is done at the first `session.status_idle` with `stop_reason` `end_turn` and no run open, excluding an idle that the app's own request caused.